Switching sessions between an old and a new agent configuration without deploying anything is possible in Claude Managed Agents (beta) because configuration lives on the server. Each update that changes the agent is stored as a new version, and a session can be pinned to the one you choose. The Claude Agent SDK works differently: `ClaudeAgentOptions(...)` in Python, or `options` in TypeScript, gets built per run. The stored, versioned agent comes from a single call to `client.beta.agents.create(...)` in Python, also available as `POST /v1/agents` and `ant beta:agents create`.